**Code review: a chat handler on Claude Opus 5.6 in PHP**

The pull request calls Claude Opus 5.6 through the Anthropic PHP SDK and is meant to show the model's reasoning next to its answer:

```php
$message = $client->messages->create(
    model: 'claude-opus-5-6',
    maxTokens: 16000,
    thinking: ['type' => 'adaptive'],
    messages: [['role' => 'user', 'content' => $question]],
);
echo $message->content[0]->text;
```

**Comment 1: the first block may not be text.** Thinking blocks, which carry the reasoning, are placed before the `TextBlock` in `$message->content`. Reading `->text` on a first block that is a `ThinkingBlock` throws. Iterate and check each block:

```php
use Anthropic\Messages\ThinkingBlock;

foreach ($message->content as $block) {
    if ($block instanceof ThinkingBlock) {
        echo $block->thinking;
    } elseif ($block->type === 'text') {
        echo $block->text;
    }
}
```

**Comment 2: prefer `instanceof` here.** The test `$block->type === 'thinking'` detects the block too. This project runs PHPStan, and `instanceof ThinkingBlock` narrows the type for that analyzer.

**Comment 3: the reasoning panel will be blank.** Opus 4.7+, Sonnet 5+, Fable 5/5.1/5.2 and Mythos 5/5.1/5.2 omit thinking text by default, and Opus 5.6 falls in that range. Opt in with `thinking: ['type' => 'adaptive', 'display' => 'summarized']`.

**Comment 4: plan for later turns.** If the handler passes thinking blocks back in a multi-turn conversation, it must keep `$block->signature` exactly as received. The signature is an opaque string, so store it verbatim, with no trimming or rewriting.